**Retrospective: the deploy job that had a rule but no workspace membership**

Our team set up workload identity federation (WIF) through the Admin API so that a GitHub Actions workflow could exchange its GitHub token and act as a service account. The Python script ran with an `org:admin` OAuth token in `ANTHROPIC_AUTH_TOKEN`, which service account and federation calls require, and it created three objects:

```python
sa = client.beta.organization.service_accounts.create(name="inference-worker", organization_role="developer")
issuer = client.beta.organization.federation.issuers.create(
    name="github-actions",
    issuer_url="https://token.actions.githubusercontent.com",
    jwks={"type": "discovery"},
)
client.beta.organization.federation.rules.create(
    name="gha-deploy",
    issuer_id=issuer.id,
    match={"audience": "https://api.anthropic.com",
           "claims": {"repository_id": "<repo-id>", "repository_owner_id": "<owner-id>",
                      "ref": "refs/heads/main", "event_name": "push"}},
    target={"type": "service_account", "service_account_id": sa.id},
    workspace_id="wrkspc_...",
    oauth_scope="workspace:developer",
    token_lifetime_seconds=600,
)
```

**What was correct.** The issuer pointed at GitHub's token URL with `jwks` set to discovery. The rule referred to the issuer by `issuer.id` and to the service account by `sa.id` inside `target`. It also carried a name, a match, a workspace, a scope and a 600-second lifetime, and main was protected, as this match demands.

**What was missing.** We had rehearsed against the Default Workspace, where a service account is already present. The production rule named a different workspace. Token exchange needs the target service account to be in the rule's workspace, and naming that workspace in `workspace_id` does not put it there.

**Fix.** One more call, made with the same OAuth token:

```python
client.beta.organization.service_accounts.workspaces.add(
    sa.id, workspace_id="wrkspc_...", workspace_role="workspace_developer"
)
```

The script now runs this step for every workspace except the Default Workspace, where it is skipped.